**Subagent support across Claude developer products**

The Agent SDK and Claude Managed Agents each include their own support for subagents, helpers that take one piece of a task and return an answer to the main agent. The Claude Messages API works differently: there, a subagent is something you build by sending a separate request with its own `messages` array and giving the result back to the main agent.